**Fact-check: five errors in a team wiki's history of the Claude Platform**

An editor reviewed an internal wiki entry about the Claude Platform in 2024 and corrected these statements.

*Claim: "Claude Sonnet 3.5 launched on the Claude API only."* Incorrect. When it became available on June 20, 2024, as Anthropic's most intelligent model at that time, it was offered across the Claude API, Amazon Bedrock and Vertex AI.

*Claim: "Tool use was still in beta when Claude Sonnet 3.5 arrived."* Incorrect. Tool use had come out of beta three weeks earlier, on May 30, 2024. The change covered the Claude API, Amazon Bedrock and Vertex AI, and it removed the need for a beta header.

*Claim: "The Claude 1 models were retired on September 4, 2024."* The date belongs to a different event. September 4, 2024 was the day Anthropic announced the deprecation of the Claude 1 models. Their retirement, along with the Instant models, followed on November 6, 2024.

*Claim: "Browser use of the SDK needed no configuration once it was supported."* Incorrect. Support arrived on August 22, 2024, when Claude API responses began returning CORS (cross-origin resource sharing) headers. A developer still had to enable the feature with this option in the SDK instantiation:

```
dangerouslyAllowBrowser: true
```

*Claim: "The prompt generator was released as part of the SDK."* Incorrect. It appeared in the Developer Console on May 10, 2024, as a tool that helped developers guide Claude to produce high-quality prompts tailored to their specific tasks.